A grader agent reviewing a cited brief has to know what counts as enough on each topic, how to test each source, and how to report what it found. One rubric for Outcomes in the Claude Managed Agents beta, published in the Claude Cookbook, answers those needs in order. It opens with a coverage checklist giving a concrete bar per topic, continues with a citation check applied to each `[n]` source entry, and closes with a mandated output format.